Priya leads a small team at an online tutoring company. Their new service books lessons as Zoom meetings and tracks attendance from Zoom's event notifications. Before approving the launch, she wants a short checklist of what must happen when something goes wrong.

The Zoom plugin for Claude, found at `partner-built/zoom-plugin` in anthropics/knowledge-work-plugins, has one. Its guide "Automatic Skill Chaining: REST API + Webhooks", in the `general` skill's references, sets four failure-handling minimums for workflows that mix synchronous REST calls with asynchronous webhook events:

1. REST call failures: retry with jitter for `429/5xx`, and do not blindly retry `4xx` business errors.
2. Webhook ingestion: always return `200` after durable enqueue or local persistence.
3. Idempotency: dedupe by `event_id` or by (`event`, `event_ts`, `meeting_uuid`).
4. Reconciliation: poll REST periodically to repair missed webhook events.

Priya checks the team's code against each item.